A coding-bootcamp tutor bot, written in C#, should answer students' .NET questions with help from tools that live on a remote MCP server. Its author expects to write glue code between that server and Claude. With the Anthropic C# SDK, tools from the MCP C# SDK (the `ModelContextProtocol` library) work directly once `AnthropicClient` is exposed as `IChatClient`, the chat interface from `Microsoft.Extensions.AI.Abstractions`.

```csharp
using Anthropic;
using Microsoft.Extensions.AI;
using ModelContextProtocol.Client;

AnthropicClient client = new();

IChatClient chatClient = client.AsIChatClient("claude-opus-5-6")
    .AsBuilder()
    .UseFunctionInvocation()
    .Build();

McpClient learningServer = await McpClient.CreateAsync(
    new HttpClientTransport(new() { Endpoint = new("https://learn.microsoft.com/api/mcp") }));

ChatOptions options = new() { Tools = [.. await learningServer.ListToolsAsync()] };

Console.WriteLine(await chatClient.GetResponseAsync("Tell me about IChatClient", options));
```

Four steps happen here. The builder chain creates the chat client with `UseFunctionInvocation()`. `McpClient.CreateAsync` connects to the server over `HttpClientTransport`. `ListToolsAsync()` supplies the tools, which are spread into `ChatOptions.Tools`. Finally, `GetResponseAsync` sends the question along with those options.